Each weekday morning, an accounts clerk named Rosa waits for a developer to remember to kick off the agent that builds her order report. The developer would like it to start on a timetable without anyone touching it.

The optional `schedule` argument of `anthropic_beta_deployment`, a resource in the Anthropic Terraform provider, does this. A deployment binds an agent to what it needs to run autonomously, and when `schedule` is present, the deployment fires automatically on a recurring cron schedule. The documented example looks like this:

```terraform
schedule = {
  cron = {
    expression = "0 9 * * 1-5"
    timezone   = "America/Los_Angeles"
  }
}
```

Both `expression` and `timezone` are required once `schedule` is set, so the developer cannot give a cron expression alone. One cost point matters for recurring runs: without `budget`, sessions have no spend cap of their own, and a budget applies per session, not across runs.